**IT says I can use my work account for the gateway in Claude Code. What do I actually click?**

*First week here! I switch between the terminal and VS Code.*

This works once your administrator has set up company-account sign-in to the LLM gateway and you're on Claude Code v2.1.347 or later. Sign in on each computer you use.

In the terminal, start `claude`. If no sign-in screen appears on its own, run `/login`. Press Enter, and a page opens in your browser where you complete the sign-in.

In VS Code, send a message first, which brings up the sign-in screen. Choose **Cloud gateway** there, and then click **Sign in**.